Quarterly housekeeping at a museum audio-guide company includes replacing every shared secret. The engineer in charge searches the Anthropic SDK for a call that swaps the secret that signs notifications from Claude Managed Agents, and another that adds a second receiving URL for staging.

Neither call is available. Managed Agents webhooks, the signed POST requests that Anthropic sends when a resource changes state, have no programmatic endpoint-management API yet. Endpoints are registered only in the Console, under Manage -> Webhooks, and secret rotation is supported from that same page.

The housekeeping checklist therefore gets two manual steps. Someone opens Manage -> Webhooks to rotate the secret, and adds the staging URL there with its event types. A new endpoint's `whsec_` secret is shown once at creation, so it is stored immediately. The SDK's part is the receiving side: `client.beta.webhooks.unwrap()` verifies deliveries.